A month or more is what a single playable ad, an interactive mini-game promoting a mobile game, can take to produce manually. That slow pace collides with a second constraint: since studios can't tell in advance which creative will succeed, they need to try dozens of concepts before a handful prove themselves. Both points come from Anthropic's case study on Sett, which makes playable ads with AI.